To work out how much to accrue for items received but not yet invoiced, a preparer has four places to look. One is employee expense reports that have been submitted but not processed. Another is recurring vendor arrangements, for example utilities, subscriptions and professional services. Contracts under which services were rendered but remain unbilled are a third, and open purchase orders with confirmed receipts complete the set. This list for accounts payable accruals comes from `journal-entry-prep`, a skill in Anthropic's Finance & Accounting plugin.